**Worked example: one test fix in Claude Code, five requests**

Lydia Hallie's Claude Code article of August 14, 2026 traces what is sent after a user types "fix the failing test in `utils.test.ts`". Two terms help. Prefill is the phase in which the model reads input tokens, and decode is the phase in which it writes output tokens one by one, which keeps the GPU busy longer per token and puts output at roughly 5x the input price.

- **Request 1** holds the system prompt with tool definitions, `CLAUDE.md` and the message. Nothing is cached yet, so all of it is prefilled and written to the prompt cache.
- **Request 2** follows the model's Read call for `utils.test.ts`. Only the call and the file are new.
- **Request 3** adds a Read of the file under test.
- **Request 4** adds an Edit and its result.
- **Request 5** adds the output of `npm test`. The tests pass and the model replies with a summary. With no tool call, there is no sixth request.

Every request carried the whole conversation so far, which is why a typical turn sends tens of thousands of tokens in and gets a few hundred out. Prompt caching reduces the cost: when a request opens with exactly the tokens the server just saw, it loads the stored state and prefills only the remainder. Writing to the cache costs up to 2x normal input, once per token, and reads at a fraction of the input price follow on every later turn.

Each step here appended a tool result at the end, the ideal case, since nothing sits behind it to reprocess. The bill per turn is cache reads on the history, full input price on new material and output price on the response.